"Which folder do I tell it to look in?" A weather-station hobbyist is writing instructions for an agent that adds unit tests to her data-logging code, and she wants to name a definite directory in those instructions.

With Claude Managed Agents she picks that directory herself. A GitHub repository is attached to a session as a resource of type `github_repository`, and the resource's `mount_path` key sets the path at which the repository is mounted for that session. Mounting `https://github.com/org/repo` at `'/workspace/repo'` gives her the path to write in her prompt.

```php
$resources = [
    [
        'type' => 'github_repository',
        'url' => 'https://github.com/org/repo',
        'mount_path' => '/workspace/repo',
        'authorization_token' => 'ghp_your_github_token',
    ],
];
```

In the PHP SDK, this array is passed as the `resources` argument of `$client->beta->sessions->create`, in the SDK's beta namespace.